One model refuses, a second model is asked, and the same conversation would be cached and paid for a second time. Claude Platform offers a way around that charge: include the token from the refusal in the retry, and the retry is billed at cache read prices (the rate depends on the model). Redemption works the first time for most retries. Stepping down to a simpler request becomes necessary only if the API returns a 400 error. The feature is fallback credit, in beta behind the header `fallback-credit-2026-07-01`.